**I expected an empty response after deleting an RBAC group through the Claude API. What does success actually look like?**

Success is HTTP 200 with a JSON body, not an empty reply. Here is an example response from the Delete RBAC Group endpoint (`DELETE /v1/organizations/rbac_groups/{rbac_group_id}`):

```json
{
  "id": "rbac_group_012rppKaSVsmTo6NqRDXQXNF",
  "rbac_group_id": "rbac_group_012rppKaSVsmTo6NqRDXQXNF",
  "type": "rbac_group_deleted"
}
```

In this example, `id` and `rbac_group_id` carry the same group ID, and `type` is `rbac_group_deleted`. The returned object is called `BetaDeletedRBACGroup`. The endpoint is in beta and, like the rest of the RBAC Groups API, is available to Claude Enterprise organizations only.